Mei works in a large infrastructure repository where one folder's instruction file is outdated and contradicts the rest. She knows Claude Code can leave certain `CLAUDE.md` files out, but the file in her way is an `AGENTS.md`, and she isn't sure the same control reaches it.

It does. The Claude Code engine has a setting named `claudeMdExcludes`, which exists for user, project and local instruction files. It also applies to the `AGENTS.md` files read by agents-md, the built-in plugin that loads `AGENTS.md` the way Claude Code loads `CLAUDE.md`.

The setting belongs to the engine and is separate from the plugin's own option, `instructionFiles`, which selects one of four overall modes. Mei can keep her current mode and use `claudeMdExcludes` for the outdated file, rather than switching to `claude-md`, where the plugin adds no `AGENTS.md` files at all.